**Owner and Primary Owner powers over design systems in Claude Artifacts**

In Claude Artifacts on Team and Enterprise plans, the Owner and Primary Owner roles alone can share a design system with everyone in the organization, set or remove the organization default, and delete another person's design system that is shared with everyone. Members holding the User role, the Admin role, or a custom role can't share organization-wide or change the default. Any user with access to design systems can still create one, share it with specific people, and delete their own.